**I'm building a router that sends short prompts to one Claude model and long ones to another. Can I get the length up front, or do I have to send the message and look afterwards?**

You can get it up front. The Claude API has a token counting method, `messages/count_tokens`, that tells you how many input tokens a request contains before you send it to Claude. Choosing a model for a request is one of the things it is meant for. The same number lets you stay ahead of rate limits and costs, and lets you trim or expand a prompt toward a target length. Treat the result as an estimate, since the input tokens actually used when the message is created can differ by a small amount.